**No Kubernetes here, only Docker Compose. Should I wrap my MCP tunnel proxy settings in `gateway.config`?**

That wrapper belongs to the Helm chart. When the Claude Enterprise MCP tunnel stack runs on Docker Compose, the `mcp-proxy` fields go in `config/mcp-proxy.yaml`, and `upstream` sits at the top level of that file. Keep exactly one `upstream` key and merge new lines into it. With an example path and range:

```yaml
upstream:
  allowed_ips:
    - 192.168.0.0/16
  tls:
    ca_file: /certs/ca-bundle.crt
```

If you set `ca_file`, which is the path of a CA bundle that verifies `https://` routes, supply that bundle as a read-only bind mount on the `mcp-proxy` service. Apply the change if the stack is already running.